**I've never run professional development before, and I'm nervous about standing in front of colleagues with slides I didn't write. How will I know what to say or how to run the activities in the Claude Academy pK-12 AI Fluency workshop?**

Use the facilitator guide. It is part of the kit in Claude Academy's "AI Fluency for pK-12: Train the Trainer" course, and it covers every slide of the workshop deck. For each one, the guide lists the key points to make and explains how to set up the activity. Its purpose is to let you lead the session with confidence, so reading it alongside the deck beforehand shows you what each slide calls for.